**Formatting text and times for Asana API requests**

Formatted text in Asana has to be written in a restricted HTML subset inside one `<body>…</body>` element; tasks take it as `html_notes` and stories (comments and activity) as `html_text`. Unformatted text goes in `notes` or `text`. A due time given as an ISO 8601 timestamp belongs in `due_at`, and a calendar date in `YYYY-MM-DD` form belongs in `due_on` or `start_on`. The asana-api skill in Anthropic's claude-tag-plugins repository adds that two parameters accept either ISO 8601 or the literal `now`: `completed_since` and `modified_since`.